An agency lead named Tomás has just signed a new client. Before setting anything up in Stytch, he wants to see which projects already exist, and then start a fresh one for the client's app.

Both steps are covered by the Stytch MCP Server, which comes with the Stytch plugin in the Claude marketplace and enables AI assistants to programmatically manage a Stytch Project. It offers two project tools:

```
createProject
listProjects
```

`listProjects` answers the first question by listing projects, and `createProject` makes a new one. Tomás would have the assistant call `listProjects` first, check that the client has no project yet, and then call `createProject`. These are the only two tools on the Stytch listing that act on projects as a whole; the others handle items such as Redirect URLs, tokens and Email Templates.